A natural-language-to-SQL tool for retail analysts, built on Claude, has an eval harness inherited from another team. When a generated query fails, the harness quietly tries once more and marks the case green if either try works. The developer is about to use this harness to look for a cheaper model or a lower effort setting.

That scoring rule has to be switched off first. In a cost-reduction search, each configuration being compared is an arm, and auto-retry scoring that passes a case on either attempt should be disabled before any arm is believed. With it on, a case that failed and then succeeded is scored the same as one that succeeded straight away.

The developer turns the rule off for all arms and completes the other wiring checks: the model id is recorded from the response, and usage fields are confirmed for each case.